Google Play Store subscriptions to Claude Pro, Max, or Ultra are handled through a request when a personal Claude account migrates to a Team or Enterprise organization. As part of the move, Anthropic asks Google Play to cancel the subscription and refund the unused time. These refunds usually arrive in one to two weeks. The subscriber should look in Google Play afterward and cancel the plan there if it still shows as active.